Halfway through a quote, a customer of a moving company leaves to measure the sofa. The measurements come back, the chatbot sends just that message, and Claude's API answers with a 404.

The bot uses message threads, a beta Messages API feature that holds a conversation on the server briefly. A 404 with the code `thread_not_found` on a continue request means the API can no longer continue that thread. The remedy is a replay: a new create request with the full conversation, the new message included, plus `system` and `tools`. In the Python SDK, using the bot's own saved values:

```python
replayed = client.beta.messages.create(
    model="claude-opus-5-6",
    max_tokens=1024,
    system=system_prompt,
    tools=tools,
    messages=history + [new_message],
    thread={"type": "create"},
    betas=["message-threads-2026-08-12"],
)
```

The next turn continues from `replayed.id`. Code that uses the SDK thread helper, `client.beta.messages.thread(...)`, gets this replay automatically.